**429 and `retry-after` on the Claude Academy enrollments endpoint**

A 429 from `GET /v1/organizations/academy/enrollments` means that your organization sent too many requests. This Admin API endpoint for Claude Academy enrollments has a limit of its own, besides the Admin API's rate limit. The `retry-after` header gives the number of seconds to wait; try again after that wait, and send one request at a time.